A business development rep is writing to someone who has barely interacted with her company, so there is little on record to mention. She needs a timely reason to get in touch.

The compose-outreach skill in the Common Room plugin tells Claude to search the web when Common Room's signals are thin or when the user asks for external hooks. When Common Room returns strong signals, Claude uses them and skips web search. The skill gives two searches:

```
"[company name]" funding OR acquisition OR launch OR announcement
"[contact full name]" "[company name]"
```

The first covers the last 30 days. The second looks for recent articles, interviews, posts or talks. From the results, the skill prefers hooks that are public, under two weeks old and a sign of change, such as growth, a new role, a new product or a new market.